**Q: I've run operations for advisory firms for years, and I want to know exactly what the Claude for Financial Advisors rebalance skill writes to our analytics platform. What's the full list?**

The list has two items. Under its instructions, the only writes the portfolio-rebalance-review skill in Anthropic's Claude for Financial Advisors plugin makes are the saved portfolios that its analytics read. One is the current book, meaning today's holdings. The other is the proposed book, saved only when the advisor asks to compare current against proposed. Each save requires the advisor's agreement. The skill saves no proposals or models to the analytics platform, and it makes no change to the platform's advisory-fee preference. The plugin has no tool that deletes a saved portfolio afterwards.